**Claude Opus 5.5 at `low` effort: work per task**

Set to `low`, Claude Opus 5.5 spent fewer tokens on each coding task than Claude Sonnet 5.5 spent at `high`, its default. Effort is the per-request Claude Platform setting that exchanges cost for intelligence. In Anthropic's September 2026 runs on a 478-problem SWE-bench Pro subset, Opus 5.5 at `low` produced a little over half of Sonnet 5.5's output tokens and a little over a third of its cache reads (prompt tokens served from the prompt cache). Each setting pools two runs, and scores on this subset are not comparable to the public leaderboard.